**"undefined reference to `CreateZoomVideoSDKObj'"**

"undefined reference to `CreateZoomVideoSDKObj'" is a linker error seen in Zoom Video SDK for Linux builds. According to the Zoom plugin, a partner-built Claude plugin in Anthropic's knowledge-work-plugins repository, the cause is that the project does not link `libvideosdk.so`. The plugin's fix points CMake at the SDK library folder and links the `videosdk` library to the project target:

```cmake
link_directories(${CMAKE_SOURCE_DIR}/lib/zoom_video_sdk)
target_link_libraries(${PROJECT_NAME} videosdk)
```